**I'm writing a wrapper script around `claude self-hosted-agent-proxy run` and I've seen it exit with both 78 and 1. Can I just retry on either?**

Retrying on 78 is pointless. When the self-hosted Agent Proxy fails to start, status 78 marks a refusal that no restart will fix, such as a missing Agent Proxy key or a mistyped `run` command, so someone has to correct the cause first. Status 1 is the catch-all for any other startup failure, such as a download that failed or a certificate authority (CA) file the proxy can't load. A third status, 2, covers missing or invalid settings and a log file or hooks folder that the proxy can't use.